**`NewBetaToolFromJSONSchema`: argument order and the `err` check**

`toolrunner.NewBetaToolFromJSONSchema` makes a tool for the Anthropic Go SDK's beta tool runner. Its arguments come in a fixed order: the tool's name, its description, and the handler function that does the work. The call can fail, so it returns an error beside the tool, and that error is checked before the tool is used.

```go
weatherTool, err := toolrunner.NewBetaToolFromJSONSchema(
    "get_weather",
    "Get current weather for a city",
    handler,
)
if err != nil {
    log.Fatal(err)
}
```